**Q: I'm writing a parser for our collector. Which timestamped events do the Claude for M365 spans contain?**

The Claude for Excel, PowerPoint, Word and Outlook add-ins attach OpenTelemetry span events for lifecycle transitions:

| Span | Events |
| - | - |
| `agent.query` (a turn) | `exception`, `file_upload` |
| `agent.stream` (a main model call) | `first_token`, `stream_complete`, `stream_error` |
| `agent.tool_execution` (a tool call) | `tool_init`, `tool_run`, `tool_result`, `tool_error` |
| `agent.compaction` (a summarization) | `compaction_start`, `compaction_complete`, `compaction_error` |
| `file.upload` | `exception` |

Handle three special cases. A PowerPoint slide worker's tool call has no `tool_run` event. `agent.subagent_stream` gets `exception` only when a slide's visual check or a slide worker's request fails. Completed `agent.stream` spans also carry the `office_agent.token.usage` counter event. Custom collectors are available for Claude Enterprise and direct-provider deployments.